Code that sets `budget_tokens` by hand is using the manual thinking mode of earlier Claude models, and that mode is called extended thinking. A different arrangement leaves the amount of thinking to the model, while the developer guides it through the effort parameter. That second arrangement, found on models such as Claude Opus 5.5, goes by the name adaptive thinking.